**Comparing Suffix Patterns Across Zoom Scope Groups**

Zoom's granular OAuth scopes are permission strings for individual API endpoints, and many end in `:admin` or `:master`. The Zoom plugin for Claude, in Anthropic's knowledge-work-plugins repository, lists them in `skills/oauth/references/granular-scopes.md`. Which endings appear depends on the product area.

| Group | No suffix | `:admin` | `:master` |
|---|---|---|---|
| Roles | yes | yes | yes |
| Survey Management | no | yes | yes |
| Auto Dialer Prospect Management | no | yes | no |
| Billing | no | five endpoints | all |
| Calendar's calendar list | yes | no | no |

Roles is the broadest case: every Zoom Account Roles endpoint comes in all three forms, as in `role:read:list_roles`, `role:read:list_roles:admin` and `role:read:list_roles:master`.

Survey Management drops the plain form. Its four read-only endpoints use `survey_management:read:survey`, `survey_management:read:list_survey_instances`, `survey_management:read:list_survey_answers` and `survey_management:read:list_surveys`, always followed by `:admin` or `:master`.

Zoom Auto Dialer has one entry, `zoom_auto_dialer:update:prospects:admin`.

Billing leans toward `:master`. An `:admin` alternative exists only for `billing:read:plan_information`, `billing:read:invoice_details`, `billing:read:billing_information`, `billing:read:list_invoices` and `billing:read:plan_usage`; the remaining Billing endpoints are listed as master-only.

At the other end, the Zoom Calendar endpoints for a user's own calendarList carry no suffix at all: `calendar:write:calendar_list`, `calendar:delete:calendar_list`, `calendar:update:calendar_list`, `calendar:read:calendar_list` and `calendar:read:list_calendar_lists`.